`modal.Volume` is what the claude-cookbooks script `modal_app.py` uses by default for persistence when it deploys Anthropic's example research agent to Modal. The volume is mounted at `/data`, the default value of the agent's `CLAUDE_CONFIG_DIR` environment variable. This is the same approach taken by Tier 1, the local Docker deployment. As a result, session transcripts survive sandbox restarts.